One path, /v1/organizations/federation_rules/{federation_rule_id}/workspaces, serves two needs for an organization's federation rule: GET shows the rule's workspaces and POST attaches another one. In the Anthropic Python SDK the first yields `SyncPageCursor[FederationRuleWorkspace]` and the second yields a single `FederationRuleWorkspace`. Both calls take the rule's ID as their first argument. The methods are `list` and `add` (not `create`) on `client.organization.federation.rules.workspaces`.

```python
# client: SDK client; params: request parameters
link = client.organization.federation.rules.workspaces.add(
    federation_rule_id, **params
)  # FederationRuleWorkspace
links = client.organization.federation.rules.workspaces.list(
    federation_rule_id, **params
)
```